A bot has opened a pull request that upgrades the Go SDK in a ticketing system for concert venues. The release freeze starts tomorrow, and the code that manages Claude's uploaded instruction folders leans on beta-era types throughout. Nobody has time to rewrite it this week.

Holding the upgrade is the right call. The folders are Agent Skills, and SDK releases that still send `skills-2025-10-02` from the beta namespace (`client.Beta.Skills` in Go) are typed to the beta response shapes. Go SDK 1.68.0 is where the header stops and the namespace starts returning the same shapes as `client.Skills`. Code that depends on the old types should stay on an earlier release until it is migrated.

Waiting doesn't break the integration: migration is optional, and requests carrying the header continue to work and return beta shapes.